**Reasoning in place of predefined workflows: the case of Tasklet**

Most workflow automation tools, as Anthropic's Tasklet case study describes them, ask users to think like programmers and map every branch and edge case in advance. Tasklet, a North American productivity software startup built on the Claude Platform, works differently. A user describes what an agent should do, and the agent reasons through how to do it. The agents run in the cloud, so they continue working 24x7 even after the user closes the laptop.

This design was a deliberate architectural choice: the model reasons through the workflow and is not constrained by predefined logic. Andrew Lee, Tasklet's CEO and a co-founder of Firebase, recalled the earlier objection that such an approach was unreliable because models weren't smart enough. His answer was, "But the models are smart enough now."

An architecture of this kind depends on iteration, meaning repeated rounds of calling a tool, thinking about the result and acting again. The Tasklet team had years of production experience with every major model family and found that most models handle single-turn questions well. Differences appeared when a task needed iteration. Lee said that other models get off track after a few iterations, whereas "Claude can just iterate a lot longer at a high quality level." At the time of the case study, Tasklet's product ran on Claude Sonnet 4.6 and Claude Opus 4.6.

The difference compounds. One Tasklet task might take dozens or hundreds of tool calls, such as reading an email, looking up a CRM contact and updating a spreadsheet. Over a full workflow, a small reliability gap at each step grows into a large gap in success rate.